The API route for marking a customer as eligible for Enterprise Frontier Safeguards (EFS) works on user profiles and is the alternative to the Claude Console. If the customer has no user profile yet, the platform creates one. It then marks the profile as eligible, sending the same request that it would for zero data retention (ZDR). A single request that both creates and marks the profile is also available.